An engineering team that has already filled in its matrix of criteria, weights and design options, and has analysis results in hand, still needs a scored comparison and a memo recording the decision. Producing those two documents, with a citation attached to each score showing where it came from, is the job of a skill named trade-study-report. It ships inside the Claude for Manufacturing plugin in the GitHub repository anthropics/claude-plugins-official.